# Decision Guide: Meeting SDK or Video SDK in the `zoom-general` Example Router

The example TypeScript router for the `zoom-general` skill, in the partner-built Zoom plugin of Anthropic's knowledge-work-plugins repository, settles SDK questions before anything else. It does this as a hard guardrail, so that SDK embed and custom-video requests do not fall back to REST.

**Which intent does the wording show?** Three boolean signals, set by keyword matches on the lowercased prompt, decide the branch:

- `meetingEmbed`: "meeting sdk", "embed meeting", "join meeting ui", "client view" or "component view".
- `meetingCustomUi`: phrases such as "custom meeting ui", "zoommtgembedded", "zoomapproot" or "component view".
- `customVideo`: "video sdk", "custom video", "attachvideo" or "peer-video-state-change".

Because "component view" sits in both meeting lists, it sets two signals at once.

**Which skill becomes primary?** `pickPrimarySkill` tests these cases from the top:

| Signals | Primary skill |
|---|---|
| Custom meeting UI | `zoom-meeting-sdk-web-component-view` |
| Meeting embed, no custom video | `zoom-meeting-sdk-web` |
| Meeting embed with custom video | `zoom-meeting-sdk` |
| Custom video, no meeting embed | `zoom-video-sdk-web` |

**What if the intents conflict?** `validateDecision` records warnings. It adds one whenever meeting embed, custom meeting UI or custom video intent was detected but the chosen primary skill does not match it. Two further warnings give direction. With custom meeting UI and custom video together, the advice is to prefer the Meeting SDK Component View unless the user explicitly wants a non-meeting session. With a REST signal alongside meeting embed or custom video, the text reads "mixed SDK + REST intent; keep SDK as primary and use REST only for resource workflows".